A tool-rental counter is getting an assistant that books out drills and ladders. The developer doesn't want to hand-write checks such as "is `days` a number?" at the top of the booking function, and must pick a way to define the tool.

In the Claude TypeScript SDK's beta tool runner (`client.beta.messages.toolRunner`, which loops over turns and calls each tool's `run`), `betaZodTool` does this checking. The runner validates every input against the Zod schema before calling `run`, catching missing or mistyped fields that the tolerant parser let through.

```typescript
import { betaZodTool } from "@anthropic-ai/sdk/helpers/beta/zod";
import { z } from "zod";

const rentItem = betaZodTool({
  name: "rent_item",
  description: "Book out a rental item",
  inputSchema: z.object({ item: z.string(), days: z.number() }),
  run: async ({ item, days }) => `${item} booked for ${days} days`,
});
```

The alternative, a `betaTool()` defined with JSON Schema, is not validated at runtime. Its `run` has to check its own input.